Finance, HR and sales at Oksana's company all want to plan in Pigment. As the person leading the rollout, she has to decide whether they share one application or get several, how data should move between them, and how changes will travel between environments.

These are design decisions, and the Pigment plugin in the Claude marketplace has a planning skill aimed at them, called architecting-multi-application-solutions. It is meant for three situations: deciding how to split work across Pigment applications, designing Hub-and-spoke data flows, and planning Test & Deploy across environments.

Oksana's questions line up with that list. The one-or-several choice is the split across applications, the movement of data is where Hub-and-spoke design comes in, and her release question is Test & Deploy planning.